Features get marked as passing in `feature_list.json`, the list of test cases, as they are implemented one at a time from the second session onward. Every such session continues from the point where the one before it stopped. In the Autonomous Coding Agent Demo of Anthropic's claude-quickstarts repository, this work in sessions 2 and later belongs to the Coding Agent, which is paired with an initializer agent in a two-agent pattern.